**Troubleshooting `compact_before_next_turn()` in the Anthropic Python SDK tool runner**

These entries cover runners from `client.beta.messages.tool_runner()` that use the `compact-2026-09-04` beta, where `runner.compact_before_next_turn()` schedules a summary to replace the message history.

*The compaction never ran.* The runner skips it with a warning when the run ends on a turn cut short with tool calls whose results were never sent, as with `stop_reason == "max_tokens"`. With the resumption beta, a turn whose last complete block is thinking or a server tool's call or result causes the same skip. Stopping at `max_iterations` or a `break` out of the loop also skips it.

*The history is unchanged after the request.* The API returned no summary. The runner logs a warning and keeps the messages as they were.

*`append_messages()` raised.* Your loop was handling the compaction response, which is about to replace the messages. Replacing `messages` through `set_messages_params()` raises at that point too, while other params remain changeable.

*Params are missing from the compaction request.* This is intended. The API doesn't accept `compaction` together with `context_management`, `stop_sequences`, a forcing `tool_choice` (`any` or `tool`) or an output format (`output_format` or `output_config["format"]`, also within each of the `fallbacks`). The runner drops them for that request and sends them again afterwards.

*Tools added or removed mid-run have reverted.* Rarely, a compaction response lacks `tool_changes` although the summarized messages changed the tools. The model then returns to the list in `tools`, and the runner doesn't notice. Call `add_tools()` or `remove_tools()` (from the `inline-tools-2026-09-15` beta) again after that compaction.